Dana manages laptops at a logistics company and has long pushed Claude Code configuration through MDM (mobile device management) and `managed-settings.json`. The company's Claude apps gateway handles sign-in but has never sent any settings. A colleague now wants to add one small policy to stop long thinking turns from timing out.

That small change has a wide effect. By default, the first Claude apps gateway policy that delivers settings turns off most MDM and `managed-settings.json` settings. This holds for a policy added just to deliver `CLAUDE_STREAM_IDLE_TIMEOUT_MS`, the variable that keeps a Claude Code stream open through long thinking. Before that policy goes into `gateway.yaml`, Dana and her colleague should check how Claude Code combines managed sources, so they know what happens to the settings she delivers today.